Worn down by a crowded alert queue, a night-shift team lead worries that catching more real attacks must mean wading through even more notifications. eSentire's results, as reported in Anthropic's customer case study, moved in both desired directions at once. eSentire is a managed detection and response provider, and its Atlas platform uses Claude to run agentic investigations, where an AI agent works a detection autonomously across endpoint, identity, network, and cloud telemetry. After deploying them, eSentire detected 41% more confirmed attacks per customer. Overall alert volume fell by 11%. More real threats were caught while the noise went down, with the AI analyzing every signal at depth.